Case files as long as 70,000 pages need dissecting, demand letters need drafting in a firm's own house style, and a firm's operations and lawyer performance need analyzing. Anthropic's customer case study lists these as the heaviest workflows that Claude runs on one platform for plaintiff-side law firms. Nightly monitoring belongs on the list too: thousands of a firm's cases are checked, and agents are deployed according to the findings. The platform in question is Eve Legal.